The Zoom plugin is a partner-built Claude plugin in Anthropic's knowledge-work-plugins GitHub repository, made for planning, building and debugging Zoom integrations. Its video-sdk skill includes an events reference for the Zoom Video SDK for Web. Among other groups, that reference covers command channel, live stream, far end camera control, subsession and whiteboard events. Every one of them is registered the same way, by passing the event name and a handler function to `client.on`:

```javascript
client.on('event-name', (payload) => { /* handle */ });
```